**What is Breezy HR MCP?**

*Question:* I was browsing the Claude marketplace and came across something called Breezy HR MCP. I run recruiting for a small team and have no idea what I'm looking at. What is it for?

*Answer:* Breezy HR MCP is a plugin on the Claude marketplace that connects Claude to Breezy so that you can manage your hiring workflow from a conversation. Its stated scope runs from job creation at one end to reporting on hiring activity at the other. The listing sums up the idea in one line: "Turn a conversation with Claude into actual work." The connection itself is made by the Breezy MCP server, which links Claude to your Breezy Hire instance, and the marketplace page offers an "Add to Claude" button.